**Q: I can't find Claude Sonnet 4.6 anymore. Did Anthropic get rid of it, and what should I pick now?**

For some plans, yes. Anthropic removed Claude Sonnet 4.6 from the model selector in Claude on the Free, Pro, Max, and Ultra plans as of December 8, 2026, and from the model list in Claude Code on the Pro, Max, and Ultra plans as of December 17, 2026. The replacement that Anthropic recommends is Claude Sonnet 5.5, so pick that one. Sonnet 4.6 did not disappear everywhere: the change left Team and Enterprise plans, including Claude Code on those plans, and Claude Platform (API) unaffected.